# Case study: moving a long report generator to streaming in the Anthropic TypeScript SDK

A team ran a Node.js job that asked `claude-opus-5-6` for very long reports through `@anthropic-ai/sdk`. Getting it stable took three rounds.

**Round one: an error that the handler missed.** The non-streaming call set `max_tokens` above 21,333, and the SDK declined to send it. The thrown class was `AnthropicError`, which signals that the SDK itself failed. The team's `catch` block tested for `Anthropic.APIError`, a child of `AnthropicError`, so the test did not match.

**Round two: a timeout as workaround.** Someone added the `timeout` option, which is in milliseconds, replaces the 10-minute default, limits each attempt and can be set on the client or per request. Any `timeout` value switches off the long-request check, so the request went out. The limit now governed the entire generation, however. On a non-streaming request the API sends headers only when the response is complete, so the clock covers all the time Claude spends responding, and reading the body counts too.

**Round three: streaming.** The job changed to `client.messages.stream()` followed by `finalMessage()`. For a streaming request, as for a file download, `timeout` bounds only the wait for response headers and never ends a stream in progress. A different limit applies instead: by default, 5 minutes with no data makes a started stream fail. The team raised `streamIdleTimeout` (milliseconds, or `null` for unlimited; valid on the client or a request). Because Node's `fetch` has its own 5-minute limit, they raised that as well:

```typescript
import { Agent } from "undici"; // version 7

const client = new Anthropic({
  streamIdleTimeout: 15 * 60 * 1000, // 15 minutes
  fetchOptions: { dispatcher: new Agent({ bodyTimeout: 15 * 60 * 1000 }) } // Node's own limit
});
```